An exact string match decides whether Anthropic recognizes who issued an Azure workload's token during Workload Identity Federation. The URL registered for your Microsoft Entra tenant has to be identical to the issuer written in the token, or the exchange for a Claude API access token fails. Tokens in v2.0 format carry `https://login.microsoftonline.com/<TENANT_ID>/v2.0`. If decoding shows `ver` equal to `1.0`, the token is v1.0 and needs the v1.0 setup. The two values being compared are the token's `iss` claim and the federation issuer's `issuer_url`.